Rafael, a build engineer, installs a Claude Code plugin from his company's marketplace and looks in `~/.claude/plugins` to read its files. He finds only links pointing somewhere else and suspects a broken install.

The install may be fine. When a plugin comes from a marketplace `command` source in link mode, Claude Code stores links in `~/.claude/plugins` instead of a copy. A `command` source is a marketplace entry whose command prints a directory, and in link mode the plugin's files stay in that printed directory. To read them, Rafael should look there.

One version condition applies: a `command` source requires Claude Code v2.1.229 or later. If a teammate on an earlier release wants the same plugin, that teammate needs to update Claude Code first.